During testing of a virtual town hall app, a front-end engineer sees the caption panel fill with half-finished versions of the same sentence, each on its own line. He is appending every piece of text that arrives.

In Zoom Video SDK for Web live transcription, each `caption-message` event carries a `done` flag that separates two kinds of text. When `done` is `false`, the result is interim and still updating. When `done` is `true`, the transcription is final. The Zoom plugin's live transcription guide, in Anthropic's knowledge-work-plugins repository, handles this by updating interim text in place and displaying only final text permanently. The two display functions below belong to the app.

```javascript
client.on('caption-message', (payload) => {
  const { displayName, text, done } = payload;

  if (done) {
    addFinalTranscription(displayName, text);
  } else {
    updateInterimTranscription(displayName, text);
  }
});
```